A market research agent gathers competitor pricing through dozens of back-and-forth Messages API calls, and some runs wander on far longer than the question deserves. Its developer tried adding "be brief" to the prompt and lowering `max_tokens`, but that limit cuts off a single response and says nothing about the job as a whole.

Task budgets address the whole job. A task budget sets a token budget across a full agentic loop, meaning the repeated sequence of requests in which Claude works toward one goal. It is set with the `output_config.task_budget` parameter in the Messages API.

The budget is advisory, so the developer should treat it as guidance for the run and not as an enforced cutoff. If the research agent must stop at an exact total, its own loop code can add up the `usage` counts that each response reports and end the run there.